**Measuring the time from preprint to journal article with Claude**

Studying how long preprints take to reach a peer-reviewed journal requires two identifiers per paper, the DOI of the preprint and the DOI of the journal article, along with publication dates. In Claude's bioRxiv connector, `search_published_articles` returns that data. A simpler option exists when only bioRxiv outcomes matter: `search_biorxiv_publications`. That tool leaves medRxiv out, so it does not report outcomes for medRxiv preprints.